Percentile bands simulated from forward assumptions must be labeled a hypothetical range when they appear in a portfolio review; presenting them as a forecast or as a plan result is not allowed. The bands are taken from the connected analytics platform's projection read. They make up the wealth projection, an optional further read that an advisor can accept at the close of the portfolio-rebalance-review skill in Anthropic's Claude for Financial Advisors plugin.